# How to rename a Managed Agents vault with curl on the Claude API

A vault in the Claude API's Managed Agents beta holds credentials for agents. These steps give one a new name and a metadata entry from a shell.

**1. Set two variables.** `VAULT_ID` holds the vault's unique identifier, a string that fills the `vault_id` path parameter of `POST /v1/vaults/{vault_id}`. `ANTHROPIC_API_KEY` holds the API key.

**2. Send the request.**

```bash
curl https://api.anthropic.com/v1/vaults/$VAULT_ID \
    -H 'Content-Type: application/json' \
    -H 'anthropic-version: 2026-10-21' \
    -H 'anthropic-beta: managed-agents-2026-04-01' \
    -H "Authorization: Bearer $ANTHROPIC_API_KEY" \
    -d '{
          "display_name": "Example vault",
          "metadata": {
            "environment": "production"
          }
        }'
```

The key travels as a bearer token in the `Authorization` header. The two Anthropic headers appear as a pair: `anthropic-version: 2026-10-21` gives the API version, and `anthropic-beta: managed-agents-2026-04-01` names the Managed Agents beta.

**3. Read the response.** The endpoint returns a `BetaManagedAgentsVault` object. A 200 response to the request above looks like this:

```json
{
  "id": "vlt_011CZkZDLs7fYzm1hXNPeRjv",
  "archived_at": null,
  "created_at": "2026-03-15T10:00:00Z",
  "display_name": "Example vault",
  "metadata": {
    "environment": "production"
  },
  "type": "vault",
  "updated_at": "2026-03-15T10:00:00Z"
}
```

**4. Confirm the change.** Compare `display_name` and `metadata` in the response with the values that were sent. The `id` field identifies the vault, and `type` has the value `"vault"`. The object also includes `created_at` and `updated_at` timestamps, along with `archived_at`, which is null in this example.